Before approving a run, a seller should hear what cannot be reversed at the destination picked. Exporting to a CRM overwrites fields on existing records. Sequences, cadences and flows send real outreach immediately and on their schedules, while HubSpot workflows run their own automation and can send emails themselves. With a Salesloft AI email task, an email is queued for the rep to review and send. RoomieAI messages that were edited remain on the contact for later enrollments, and RoomieAI composes those with no saved edit at send time. Claude is told to include the relevant warnings by the Common Room plugin's contact-actions skill in Anthropic's knowledge-work-plugins repository.